**Giving Claude a task and extra instructions after moving to v1.0**

To hand Claude a task and add guidance such as a focus on security, a v1.0 workflow uses two inputs, `prompt` and `claude_args`:

```yaml
prompt: "Review this PR"
claude_args: |
  --append-system-prompt "Focus on security"
```

In v0.x the task went into `direct_prompt` and the guidance into `custom_instructions`. Version 1.0 of Claude Code Action, the GitHub action `anthropics/claude-code-action`, deprecates both of those older inputs in favor of the form shown above.